A pay period that is still open can be missing from an unfiltered Gusto `list_payrolls` call, since that tool's date filter applies to the pay period. To locate the right payroll, Claude sets `end_date` several weeks out, filters on `processing_statuses: unprocessed`, and picks the result whose check date is nearest. It then reads that payroll through `get_payroll` and enters the approved hours, paid time off and bonuses through `update_payroll`. This is the Gusto staging sequence laid out by payroll-prep, a skill in Anthropic's small-business plugin.